A capacity analyst wants to pull several measurements over the past day from Datadog and combine them in a single request. The datadog-api skill's reference in Anthropic's claude-tag-plugins repository lists two time-series query endpoints. `GET /api/v1/query` takes `from` and `to` in unix seconds plus a `query` in metric syntax. The newer `POST /api/v2/query/timeseries` accepts multiple queries and formulas in one call, which suits her goal, and takes `from` and `to` in milliseconds:

```
{"data":{"type":"timeseries_request","attributes":{"from":<ms>,"to":<ms>,"queries":[{"data_source":"metrics","name":"a","query":"avg:..."}],"formulas":[{"formula":"a"}]}}}
```

Each query needs a `name`, because the `formulas[]` array references queries by it. A formula of the form `{"formula":"<name>"}` is a passthrough, as `{"formula":"a"}` is for the query named `a` above. If she moves between the two endpoints, she must convert timestamps between seconds and milliseconds.